Dmitri is tidying up after a finished research project. Its Claude workspace was archived last quarter, and he wants to see which service accounts had access to it. His script, which works on every active workspace, gets a 400 for this one.

That response is expected. The Claude API's List Service Account Workspace Members endpoint, `GET /v1/organizations/workspaces/{workspace_id}/service_accounts`, returns 400 when the workspace is archived. To audit memberships of an archived workspace, Dmitri approaches from the service account's side instead:

```
GET /service_accounts/{id}/workspaces
```

He calls it for the service accounts he is interested in and looks for the archived workspace among their memberships. For active workspaces he keeps using the workspace listing, which requires an OAuth access token with the `org:admin` scope, from `ant auth login --scope org:admin` or a workload identity federation rule, and does not accept Admin API keys.